**Key's in Google KMS. What goes in the mcp-registry-auth file, and how do I log in over HTTP?**

One `mcp-publisher` command covers both, and you run it twice:

```bash
mcp-publisher login http google-kms --domain="${MY_DOMAIN}" --resource="projects/${MY_PROJECT}/locations/global/keyRings/${MY_KEYRING}/cryptoKeys/${MY_KEY_NAME}/cryptoKeyVersions/1"
```

On the first attempt, the tool shows the public key as an "Expected proof record" shaped like `v=MCPv1; k=ed25519; p=${PUBLIC_KEY}`. Copy that line into `./mcp-registry-auth` and host the file at `/.well-known/mcp-registry-auth` on your domain. Then repeat the command unchanged to log in to the official MCP Registry, which is in preview. Signing relies on Application Default Credentials, so run `gcloud auth application-default login` beforehand.